The logs pipeline in an OpenTelemetry Collector's configuration is where the file exporter or the S3 exporter goes when an administrator stores logs from Claude Desktop on third-party (3P) in files. The new exporter is listed next to the exporters that the pipeline already has. Its output is not limited to Claude Desktop: the files hold every log that the pipeline receives, so logs from other applications that send to the same pipeline appear in them as well.